On `AsyncAPIResponse`, the class async clients receive from `.with_raw_response` in the `anthropic` Python SDK 1.x, members fall into two groups. Body reads are asynchronous: `await r.parse()`, `await r.json()`, `await r.text()`, `await r.read()`, and `async for chunk in r.iter_bytes():` for iteration. Metadata consists of plain attributes that are never awaited: `.headers`, `.status_code`, `.url`, `.request_id`, `.retries_taken`, `.http_response` and `.elapsed`.

```python
r = await client.messages.with_raw_response.create(...)
print(r.status_code, r.request_id)  # no await
data = await r.json()
```